Resuming an agent in Claude Managed Agents lifts the pause that an administrator applied after a risk detection flag. New sessions are able to start again, and a session that the pause stopped continues when its next message arrives. The administrator resumes by clicking **Resume** and confirming with **Resume agent**. Sandboxes ended by the pause are not restored.